**Q: I'm new to Claude Code mods and saw one called `hipaa-default`. What problem is it solving?**

A: A mod is a Claude Code plugin whose behaviour lives in a hooks module, and `hipaa-default` is the mod for an organization under HIPAA. It addresses calls that do not come from the model. When a mod makes a call of its own, or a settings hook makes one, that call is its author's code, and Claude Code does not hold it to the rules it holds the model to. The `hipaa-default` mod holds those calls to whatever an administrator blocked or denied. Code that is the organization's own is the exception, and the mod lets it pass.